Send Events does not wait for the sandbox when a Claude Managed Agents session on Amazon Bedrock has an `s3_mount` or `s3_object` resource. The request succeeds even if the sandbox never starts.

```
POST /anthropic/v1/sessions/{session_id}/events
```

Any messages the session accepted are kept when the sandbox fails to start, so the client should not send them again.